**Can my token-issuing service see which agent and environment a request is for? I'd like to log that. We run self-hosted Claude Managed Agents with `oauth_exchange`.**

Yes, both IDs are in the `session` object. The server sends your assertion callback a `POST` request with this body:

```json
{
  "version": 1,
  "purpose": "inference",
  "session": {
    "id": "sesn_011CZkZAtmR3yMPDzynEDxu7",
    "agent_id": "agent_011CYm1BLqPXpQRk5khsSXrs",
    "environment_id": "env_01595EKxaaTTGwwY3kyXdtbs"
  },
  "principal": {
    "issuer": "https://login.example.com/oauth2/default",
    "subject": "00u1a2b3c4d5e6f7g8h9"
  },
  "request_id": "req_011CSHoEeqs5C35K2UUqR7Fy"
}
```

Read `session.agent_id` and `session.environment_id` for your log, alongside `session.id` and `request_id`. The `principal` object, with its `issuer` and `subject`, identifies the caller that created the session. When you parse the body, have the callback ignore any field that it doesn't know.